A bookkeeper named Helen wants to check her Claude logins before a long holiday, but she worries that she will only see cryptic codes and won't be able to tell one login from another.

Claude's Active sessions list, under Settings > Account, describes each login (a session) with four readable details. The first is the device and browser, such as "Chrome on macOS." The second is an approximate location derived from the IP address. The third is a time labeled Updated, or Last active in the updated Settings layout, showing when the session was last used or modified by a policy change. The fourth is a Current session badge, which appears on the session she is using at that moment. In the updated layout the list itself is titled "Where you're logged in."